`--transform-error` and `--format-error` are `ant` CLI flags that act on error responses from the Claude API. They work the way `--transform` and `--format` do, with the error response as their input. For instance, `--transform-error error.message` reduces the response to its `error.message` field. When the value given to `--transform-error` matches nothing, the entire response body is printed.